Two teammates run the same Python subtitle-editing script against Claude in Amazon Bedrock with matching AWS access keys, yet the calls go out under different identities. One of them still has a token from an old experiment exported in a shell profile.

The order in which the SDK client finds credentials explains the gap. First, the client uses whatever is passed when it is created. Failing that, `AWS_BEARER_TOKEN_BEDROCK`, the variable holding a bearer token (an Amazon Bedrock API key), outranks the client's AWS credential chain. That chain includes `AWS_ACCESS_KEY_ID`, `AWS_SECRET_ACCESS_KEY` and `AWS_SESSION_TOKEN`. With the leftover token set, the access keys in that shell go unused.

Removing the variable lets the client fall back to the chain:

```bash
unset AWS_BEARER_TOKEN_BEDROCK
```

Passing credentials at client creation also takes precedence over the token.